`client.beta.sessions.resources` is the Python namespace for changing a session's files after creation in Claude Managed Agents (beta). It offers `add()` to attach an uploaded file, `list()` to show what is attached, and `delete()` to remove an item by its resource ID.

```python
resource = client.beta.sessions.resources.add(
    session.id,
    type="file",
    file_id=file.id,
)
listed = client.beta.sessions.resources.list(session.id)
client.beta.sessions.resources.delete(resource.id, session_id=session.id)
```